# Capacity Planning for Product Teams

Capacity planning asks how much work a team can take on and how that work should be divided. The `roadmap-update` skill, part of the Product Management plugin in Anthropic's knowledge-work-plugins repository, treats estimating capacity and allocating it as separate tasks.

An estimate begins with two quantities, the number of engineers and the time period. Known overhead is then subtracted, namely meetings, on-call rotations, interviews, holidays and PTO. Ramp time for new team members is factored in as well. The skill cites a common rule of thumb that planned feature work takes up 60-70% of engineers' time.

For allocation, the skill describes a split that it considers healthy for most product teams. Planned features, meaning roadmap items that advance strategic goals, receive 70%. Technical health receives 20% and covers tech debt, reliability, performance and developer experience. The remaining 10% is unplanned, a buffer for urgent issues, quick wins and requests from other teams.

These ratios are meant to move with the team's context, and the skill names four situations. A new product calls for more feature work and less tech debt. A mature product calls for greater investment in tech debt and reliability. After an incident, reliability rises and features fall. During rapid growth, more capacity goes to scalability and performance.